# UX copy review: naming the panel above a streamed Claude answer

**Screen reviewed.** A physics tutoring app calls `claude-opus-5-6` on the Claude API with thinking, the work that Claude does before it answers. The mockup has a panel titled "Claude's exact thoughts" that stays empty behind a spinner until the whole response is complete.

**Finding 1: the title is inaccurate.** The text in a thinking block is a summary. A different model writes it from Claude's full thinking and keeps the key ideas, and no `display` value returns the raw thinking. Retitle the panel "Reasoning summary."

**Finding 2: the spinner is unnecessary.** In a stream, the summary can be rendered progressively, so the app has no reason to hold it until the response finishes. Students can read along while the response is still being generated.

**Finding 3: the order of content.** Fill the panel as summary text arrives, and show the answer after it. Anthropic's example "Streaming thinking summaries" covers this summary-then-answer pattern and is the place for engineering to start. Its name is a good model for the copy, because what it displays as it arrives is a summary of the thinking and not the thinking itself.

**Finding 4: the empty state is missing.** With adaptive thinking, Claude determines for each request whether to think, so one conversation can mix turns with thinking and turns without it. Design the screen so that a turn with no summary shows only the answer.

**Finding 5: the planned "fast mode" toggle.** Setting `display` to `"omitted"` sends no thinking text ahead of a streamed answer, so the answer can start sooner. Do not label the toggle as cheaper, because the full thinking is billed with any `display` value.